**Briefing: silent failures in Anthropic's Claude analytics agent**

**The problem.** A silent failure is an analytics answer that is wrong, looks plausible, and is used without objection. Anthropic's data team, writing on June 3, 2026 about self-service analytics with Claude, named it as the failure mode that none of its online validation steps fully catches.

**Status.** As of June 2026 the team said it did not yet have a robust solution. It listed three mitigations:

- The provenance footer on each response.
- Explicit human sign-off on anything leadership-bound.
- A standing eval for each domain's top KPIs, which sanity-checks daily against the blessed dashboard.

**What the footer contains.** Each response from the internal agent states three things: its source tier, how fresh the underlying data is, and who owns the data model. The tiers are listed as semantic layer › curated reference › raw table. By the team's account the footer adds no correctness. Its value is that the person consuming the answer can judge how far to trust it.

**How to act on it.** When a footer reads "raw table, freshness unknown," the team treats that as a signal to verify the answer before forwarding it upstream. It counts the footer among the few mitigations it has for silent failures.

**A related risk.** Wrong answers do not always come from the agent's choices. The agent may use the right field in the appropriate way while the data itself is incorrect. For that reason the team calls basic data quality checks generally good hygiene. Such checks ensure that the referenced field is up-to-date, is complete, and has no anomalies.